**I'm a bit puzzled. My notes on the Claude API's MCP tunnels show the same URL for adding a certificate to a tunnel and for seeing the certificates it has. Did I copy something down wrong?**

Your notes are fine. In the Claude API's organization MCP Tunnels endpoints, one path serves two operations, and the HTTP method decides which you get:

```
POST /v1/organizations/tunnels/{tunnel_id}/certificates
GET /v1/organizations/tunnels/{tunnel_id}/certificates
```

Sending POST calls Create Tunnel Certificate, and sending GET calls List Tunnel Certificates. The `{tunnel_id}` placeholder identifies the tunnel in each case. One thing worth adding to your notes is their status: Create Tunnel Certificate and List Tunnel Certificates are both marked Deprecated in the Claude API reference.